**`listSessionSummaries` and optional methods in the conformance suite**

`listSessionSummaries` is an optional method of the `SessionStore` interface in the TypeScript Claude Agent SDK, and none of the reference adapters for S3, Redis or Postgres implements it. The conformance suite for these transcript storage adapters handles a missing optional method by letting its checks pass without testing anything. The reference adapters therefore pass the suite even though its `listSessionSummaries` checks exercise no code in them.